**Q: Claude for Manufacturing: how much of our data do the skills read and write?**

The README for Anthropic's Claude for Manufacturing plugin answers this under the principle "Your data stays yours." On the reading side, the plugin's skills read what they need for the run. On the writing side, they write only what you approve. A skill here is one of the plugin's twelve units of work, such as `quote-build`, `ncr-writeup` or `data-consolidate`, which picks up a request when you describe what you need. The approval condition holds even where a connector is able to write: Oracle NetSuite, for example, is listed as read and write, while the plugin only reads from Infor M3.